**Q: I'm new to plugins. Do I have to remember to turn Modern Web Guidance on every time my agent touches front-end code? I'm guessing it does nothing until I call it.**

That guess is mistaken. The skill in Modern Web Guidance, a Claude marketplace plugin that keeps coding agents current on web best practices, activates automatically when the agent works on web UI, layout, scroll/motion features, performance optimization, or Web APIs. For work in those areas you have nothing to remember. Direct invocation is also available: you can ask the agent to implement a feature, ask about a specific modern feature, or use the `/modern-web-guidance` command to trigger a search yourself.